Someone who hosts an MCP server and has listed it as a connector in Anthropic's directory, Claude's catalog of plugins and connectors, may need to check whether the server is healthy, see which tools get used, compare usage across products, or look at how errors break down. These four views (server health, usage by tool, usage by product, and the error breakdown) are all on the connector's dashboard in the developer portal.